A bicycle-parts shop owner on Shopify wants to know which products are driving his sales, but he has never written a database query and has no analyst on staff. Shopify's Sidekick assistant lets him ask the question in plain words. Claude, which powers Sidekick, translates complex natural-language requests into actionable insights, and that includes converting questions into ShopifyQL queries. Writing such queries previously required technical expertise, according to Anthropic's enterprise AI transformation guide for retail. The owner therefore types his question the way he would say it, and Claude produces the query behind the answer. The guide lists analytics insights becoming accessible without technical expertise among the results of Shopify's deployment.